A piano-tuning marketplace rehearsed its rollback on a test stack and saw two problems afterward: one agent could no longer begin conversations, and a conversation that had background work under way kept failing. The team wants the production rollback to avoid both.

Each symptom matches a feature used on self-hosted Claude Managed Agents 0.20.0. An older release can't start sessions for any agent that has a session advisor. Turns of a session that uses async tools can fail on it too.

Both fixes happen before the switch, with 0.20.0 still up. The team removes the session advisor from every agent that has one. For each session that uses async tools, it waits for the session to finish and then archives it. The old release is redeployed only after that.